# Listing the versions of a Managed Agents agent on Amazon Bedrock

The Claude API on Amazon Bedrock includes a beta endpoint named List Agent Versions. It answers a narrow question: which versions exist for one particular Managed Agents agent? The operation is an HTTP GET request with this path:

```
GET /anthropic/v1/agents/{agent_id}/versions
```

The segment in braces is the endpoint's only path parameter. `agent_id` is a string, and it identifies the agent whose versions the caller wants to see. Because the ID is part of the path, each request covers one agent, and a program that tracks three agents sends separate requests for each of them.

The path is appended to a regional Bedrock host. With shell variables standing in for the AWS region and the agent ID, the full URL in Anthropic's example request is:

```
https://bedrock.$AWS_REGION.amazonaws.com/anthropic/v1/agents/$AGENT_ID/versions
```

A successful response places the agent versions in a field called `data`. That field is an array, and each element is a `BetaManagedAgentsBedrockAgentListItem` object. In Anthropic's example 200 response, an element carries nine fields:

- `id`, with a value such as `agent_011CZkYpogX7uDKUyvBTophP`
- `type`, with the value `"agent"`
- `version`, a number such as 1
- `name`
- `model`
- `created_at`, `updated_at` and `archived_at`
- `resource_arn`

The example shows that `id` and `version` are separate fields: the first is a string that begins with `agent_`, and the second is a plain number.